A Claude Team plan Owner or Primary Owner who wants a prepaid balance that tops itself up can select "Reload when balance reaches" and type in the amount to reload. That auto-reload option appears right after the initial payment, which is prompted by clicking "Enable" in Organization settings > Usage. Two steps remain afterward: choosing an organization-wide monthly spend limit, and deciding whether specific users or the entire organization get access. Together these steps switch on usage credits, the paid usage that continues once a seat's included limit is reached.